**Telling approval, refusal and dismissal apart in MCP**

When a Model Context Protocol (MCP) server asks a user for input through the client, the user might approve, explicitly refuse, or dismiss the prompt without choosing. The 2026-07-28 MCP specification gives each outcome its own value so that a server can distinguish them: `"accept"` for approval, `"decline"` for refusal and `"cancel"` for dismissal. Whether the request showed a form (form mode) or pointed to an external URL (URL mode), the outcome is reported the same way, in the `action` field of the elicitation response.

```json
{
  "action": "decline"
}
```